**Memo to the platform lead: who needs organization-level access**

*Subject: role grants for Claude Models on Google Cloud (Anthropic managed)*

Two requests arrived this week. Our summarization service needs production access, and Dana wants to pull usage analytics. They call for different predefined Google Cloud IAM roles.

**The service should get `roles/claude.user` (Claude User).** It sends messages, counts tokens, creates message batches, and uploads files. Claude User contains all of `roles/claude.viewer` and adds every remaining permission on workspace resources, `environments.processWork` among them. Nothing in this workload calls for Admin.

**Dana's request needs `roles/claude.admin` (Claude Admin).** Of the three predefined roles, only Admin holds the permissions checked on our Anthropic organization, and `usageAnalytics.list` is one of those. The verb is `list`, but Claude Viewer's `get` and `list` permissions apply to workspace resources only. Before approving, note that Admin also brings `externalKeys.*` and everything Claude User can do, so Dana would be able to send messages too.

**Both grants are made in the same place.** Whichever role we choose, we grant it on the Google Cloud project. A workspace or the Anthropic organization is where the bundled permissions get checked, which is a separate matter from where the grant is made.

**Logging needs one action from us.** The product has two audit log types, Data Access and Admin Activity. Data Access is the type a route has unless stated otherwise, and it covers the Messages, message batches, models, files, and skills routes. Every call I listed for the service is therefore a Data Access call. Those logs have to be turned on, so I suggest doing that before the service goes live.